While reviewing a pull request for a yoga studio's booking site, a senior developer notices that the code joining password-protected Zoom classes uses a field named `password`, all in lowercase. The site uses Client View from the Zoom Meeting SDK for Web, the full-page meeting interface driven by the global `ZoomMtg` object.

In Client View the meeting password parameter passed to `ZoomMtg.join()` is spelled `passWord`, with a capital W. The Client View skill in the partner-built Zoom plugin (anthropics/knowledge-work-plugins) calls out this spelling in its overview table. She asks for the field to be renamed so the join payload matches the skill's example:

```javascript
const joinPayload = {
  signature: signature,
  meetingNumber: meetingNumber,
  userName: userName,
  passWord: passWord,
  success: (res) => console.log('Joined meeting'),
  error: (err) => console.error('Join failed:', err)
};
ZoomMtg.join(joinPayload);
```